Defining a rubric and letting an agent self-evaluate until it passes does not move a session into a different HIPAA category. That workflow belongs to outcomes, which sit inside Claude Managed Agents (beta), and the HIPAA ineligibility of Managed Agents reaches every one of its sub-features. The answer for outcomes is therefore inherited from the product as a whole: not eligible for HIPAA.